**Q: I clicked "30 days" before downloading the Claude Academy Org report CSV, but the file has older rows, and some courses are missing. What controls the export?**

The 30 days, 90 days, and All time buttons have no effect on the download, which explains the older rows. The export follows the Learners table's filters instead: search, course, and status. Every row matching those filters goes into the file, including rows beyond the page currently displayed. If courses are missing, check whether one of those filters is still set. When any are active and you want the complete set of rows, click "Clear all" first and then download the CSV.